With over 270 tools across 18+ toolsets, the payroll server that Check lists in the Claude marketplace includes a few entries named for searching tools, listing toolsets and running a tool. Check is a US payroll infrastructure platform. The exact identifiers of those entries are `search_tools`, `list_toolsets` and `run_tool`, and they appear ahead of the payroll-specific tools in the listing.